# How to store a pinned Agent Skill version in a settings file

Many services keep the version of a custom Agent Skill (an uploaded folder of instructions and scripts for Claude) in JSON or YAML and copy it into the `container` of each Messages API request. These steps keep the stored value correct.

1. **Know which response shape the client receives.** The Skills API is out of beta and needs no beta header. A client that still sends `skills-2025-10-02` keeps working and gets the beta shapes, and leaving the header behind is optional. The remaining steps assume requests without it.

2. **Obtain the version ID.** Read it from the response that created the version, or look it up with the List Skill Versions API. `GET /v1/skills/{skill_id}/versions/latest` resolves the newest version in a single call, and the Skill's `latest_version_id` field points to it too.

3. **Replace older values.** The beta identified versions with epoch-microsecond strings such as `"1759178010641129"`, reported in `latest_version`. Without the header, URLs use `skver_...` IDs, so store those. IDs captured under the beta with the `skill_version_` prefix are still accepted as input.

4. **Quote the value.** A version ID is always a string, even one that looks numeric.

```json
{
  "type": "custom",
  "skill_id": "skill_01AbCdEfGhIjKlMnOpQrStUv",
  "version": "skver_01AbCdEfGhIjKlMnOpQrStUv"
}
```

5. **Change the setting only on purpose.** While it stays pinned, updates to the Skill cannot alter deployed behavior. Services that use prompt caching gain as well: under `"latest"`, publishing a version with a different description can invalidate the cached prefix, and a pin avoids that.